A product coordinator has inherited a messy workspace: discussion threads on specs are waiting for replies, and documents have vague titles and sit in the wrong places. He asks whether Claude has tools for the conversation around documents and for tidying them up.

The workspace is in Productboard, and the Productboard connector in the Claude marketplace lists tools for both jobs. For comments and mentions there are four: `documents_create_comment`, `documents_get_comments`, `documents_reply_to_comment` and `documents_resolve_mention`. For organizing items there are three: `documents_create_folder`, `documents_move_item` and `documents_rename_item`.

Going by the names, the first set covers adding, getting and replying to comments and resolving a mention, while the second covers making a folder and moving or renaming an item. Claude sees only what the coordinator can see in Productboard, and a workspace admin needs to turn on MCP access first.